The Claude for Nonprofits plugin is installed automatically for nonprofits on Claude Team and Enterprise plans, and it comes at no additional cost. Those two plans are the account types listed in its Claude changelog entry. The plugin itself is a set of skills and connectors for Claude, built with about 30 nonprofits.